**Redirect URI for browser sign-in**

The browser flow for Entra ID sign-in in Claude Desktop on 3P with Microsoft Foundry needs `http://127.0.0.1/callback` registered on the app registration, under **Authentication > Mobile and desktop applications**. The host has to be written as `127.0.0.1` rather than `localhost`. When the URI is absent or differs from what is expected, the user's browser displays the error `AADSTS50011`.